**When Claude Code's `/model` picker shows a raw model ID**

A row in Claude Code's `/model` picker falls back to the pinned ID when two things hold: Claude Code does not recognize the ID pinned to that alias, and no display name is set. A recognized ID gets the model's name instead. To label the row yourself, set the variable for its family: `ANTHROPIC_DEFAULT_HAIKU_MODEL_NAME` for Haiku, `ANTHROPIC_DEFAULT_SONNET_MODEL_NAME` for Sonnet, or `ANTHROPIC_DEFAULT_OPUS_MODEL_NAME` for Opus. This `settings.json` uses a placeholder ID.

```json
{
  "env": {
    "ANTHROPIC_DEFAULT_SONNET_MODEL": "your-sonnet-model-id",
    "ANTHROPIC_DEFAULT_SONNET_MODEL_NAME": "Everyday Sonnet"
  }
}
```